**Q: I thought projects in Claude Desktop on 3P had just one admin switch. Is that so? And is there something for scheduled tasks?**

Projects have three keys, not one. In the managed configuration for Claude Desktop on 3P (third-party), `projectsEnabled` is named "Allow projects", `managedProjects` is named "Managed projects", and `projectCoordinatorEnabled` is named "Project coordinator". Scheduled tasks have a key of their own, `scheduledTasksEnabled`, which the app calls "Allow scheduled tasks".

These four keys are in the Capabilities category, and each also works with the Admin Console. By default, a key can additionally be set in an MDM profile or the local configuration file, or returned from a bootstrap server; a label on the key's entry notes any exception.